An e-commerce site tags product listings with one short Claude request each. After the developer gave the small model a way to ask a stronger model for help, input token counts rose on every call, including those where no help was requested.

The cause is the definition of the advisor tool, the beta feature that lets an executor model consult a frontier model. That definition adds about 1,000 prompt tokens per request, and it adds cost even when the executor never consults.

How much this matters depends on the task's shape. With prompt caching, a multi-turn agent loop pays for the definition at the cache-read price after the first request. The overhead therefore weighs most on short, single-request tasks such as listing tags. The developer should measure the consult rate and keep the tool only if the score gain justifies the added cost.